An attestation's value, in Security posture in claude.ai, states how the organization stands on a security control. It is one of Completed, Accepted risk, or Failed. Anthropic stores the value as one of the attestation's fields, the part that is separate from the written comment. Other fields include the control itself, when the attestation was made, the end date if there is one, and the account of the person who attested.